**One switch for a dozen servers**

Noor runs IT for an architecture practice with twelve connected services. New hires are learning how Claude works, and she wants them to see a prompt before lookups without editing twelve entries.

In Claude Desktop on 3P, version 20.3155.0 or later, some read-only MCP tools on recognized servers run without a prompt in the Claude tab. Before devices update, Noor sets `mcpPersistentAlwaysAllowEnabled` to `false`, which covers every server. Claude then asks before using these tools, except in Auto mode and bypass permissions mode.

The key changes more than read-only tools. Claude also asks before built-in web searches, and it stops using the standing approvals that users gave for other tools in the Claude tab. Scheduled tasks stop using those approvals too, unless `mcpScheduledTaskApprovalLifetimeDays` is `1` or more.